A solutions consultant plans to demonstrate Anthropic's fraud-review agent to a client, starting from an empty database. She needs to know what fills it with data, what builds the search structures, and whether anything waits for those structures to be ready.

All of that is the job of `tools.py` in the `mongodb_on_cma` package, the setup boilerplate for the "Fraud Review Agent with MongoDB Atlas and Claude Managed Agents" cookbook in the claude-cookbooks repository. The module handles MongoDB Atlas setup. It seeds the collection and creates both the vector index and the Atlas Search index. It waits until those indexes are queryable and synced, and it includes a preflight. The notebook imports these pieces rather than defining them inline, so if she wants to check how setup proceeds before her demonstration, `tools.py` is the file to read.